Over a year of experiments, Nadia, a hobbyist game developer, has added nineteen helpers to her AI client and uses four. She assumes that the rest are harmless, since she never calls on them.

They are Model Context Protocol (MCP) servers, and the roster should be kept small. All configured servers share the model's context, and the model reads each server's tool names and descriptions as instructions. A malicious server can therefore influence how the agent uses the tools of every other server, even if its own tool is never invoked. Each server added extends the surface that the others are exposed to.

Nadia opens her client's MCP configuration and removes the fifteen servers that she no longer uses. For the remaining four, she confirms where each comes from, checks that its version is pinned, and skims its tool descriptions.